A real-estate chatbot on Claude Sonnet 5.5 has run on Amazon Bedrock for months. When the developer deploys it to a brand-new AWS account, conversations with an edited system prompt start returning 400 errors.

The edits fail the prefix check, which compares `system`, `tools`, and earlier messages with what preceded each returned thinking block. On Claude Fable 5.1, Claude Opus 5.5, Claude Sonnet 5.5, and Claude Haiku 5.5, with the beta setting `prefix_mismatch_behavior` unset, the error depends on a date on two platforms. On Amazon Bedrock, it applies to AWS accounts whose first use of any Claude model there came on or after August 31, 2026. Claude Models on Google Cloud (Google managed) applies the same cutoff to Google Cloud projects. Accounts and projects that began earlier can get either a 400 error or no error, so the older account isn't exempt.